Opting in to server-side fallback, the Claude API beta that retries refused requests on another model, takes more than the `server-side-fallback-2026-07-01` beta. The beta by itself changes nothing, so when an expected fallback is missing, confirm that the request body held the field:

```json
{
  "fallbacks": "default"
}
```

Next, confirm what stopped the request, since nothing except a safety classifier refusal starts a fallback. The field also covers one request only, and model calls made by the application's tools don't inherit it.